**Decision guide: which identifier goes where in a TRES match**

Matching a TRES ledger transaction to an ERP invoice or bill involves identifiers that are easy to confuse. The tres-invoice-bill-matching skill, in the TRES Finance plugin for Claude Code, gives Claude a rule for each.

**Filling `matches[].entityId` in the `matchApAr` mutation?** Use the integer database `id` from `erpInvoices.results[].id` or `erpBills.results[].id`. The human-facing `invoiceNumber` or `billNumber` is wrong here. A string produces "Int cannot represent non-integer value", and a bill number produces "One or more Bill IDs not found".

**Filling `depositAccountId`?** Use an ERP integration account, meaning the GL account in Xero, QuickBooks Online or NetSuite that the bill will post against. A TRES wallet or internal account is the wrong kind of record, as the foreign key is against `schema_integrationaccount`. The account appears on `ErpBill.depositAccount` and `ErpInvoice.depositAccount` with the shape `IntegrationAccountQuery { id name type value }`.

**Considering `paymentToInternalAccounts`?** Leave it aside for this purpose. The query maps wallet to asset on the TRES side and helps with payout workflows, but the skill says it is not where `depositAccountId` comes from.

**Writing something the user will read?** Use readable values only. The summary table shown before any change has rows for the transaction, the invoice/bill, the payment account, fiat alignment and sync to the ERP after the match. It shows the truncated tx hash, the deposit account's name, and the invoice/bill number or the customer/vendor name. The internal IDs `subTxId`, `depositAccountId` and `entityId` belong in the mutation payload and are kept out of both the summary and the report of results.